Fatima has just finished connecting her nonprofit's GitHub organization so volunteers can hand Claude code tasks in Slack. Before announcing it, she wants evidence that the setup works. Two checks help verify GitHub access for Claude Tag, one on a settings page and one in a channel.

First, she opens claude.ai/admin-settings/source-control, the **Organization settings > Git providers** page, and looks at the **GitHub** section. Her GitHub organization should show **Connected**, the status for an account already linked to the Claude organization.

Second, she runs the end-to-end check by opening a draft pull request from a test channel. She starts a fresh thread in that channel, names the granted repository in her first message, and asks Claude for a draft PR. A repository marked **Read-only** in the channel can't be used for this, since Claude can't open pull requests there.